**Q: DBA here. I assumed the Python Claude Agent SDK's Postgres store keeps one JSON blob per session. What does the table really look like?**

The reference `PostgresSessionStore`, an implementation of the SDK's `SessionStore` transcript interface, writes one row per transcript entry, not per session:

```sql
CREATE TABLE IF NOT EXISTS claude_session_store (
  project_key text   NOT NULL,
  session_id  text   NOT NULL,
  subpath     text   NOT NULL DEFAULT '',
  seq         bigserial,
  entry       jsonb  NOT NULL,
  mtime       bigint NOT NULL,
  PRIMARY KEY (project_key, session_id, subpath, seq)
);
```

The `seq` column orders entries inside each `(project_key, session_id, subpath)` key. An empty `subpath` marks the main transcript, and `mtime` is epoch milliseconds. Since `jsonb` reorders object keys, don't byte-compare entries. The table also grows unbounded until you add a retention job.